Ama Pretorius is a technical writer who dictates long instructions to Claude Code and notices her typos only after sending them. She would like them flagged while she is still writing.

Claude Code 2.1.235 added an optional setting called `spellcheck` for this. When it is on, misspelled words in the prompt input are underlined as she types.

The feature relies on a spell checker already installed on her computer. It uses `aspell`, `hunspell` or `ispell`, so Ama needs one of those three present. Because the setting is optional, she turns it on herself. With a supported checker installed and `spellcheck` enabled on Claude Code 2.1.235 or later, she sees underlines in the prompt box before she presses Enter.